**Q: I put `"type": "number"` inside one of the `oneOf` branches in my MCP tool's input schema, expecting it to be checked every time. Why isn't that dependable?**

A subschema that fails because of a type error looks exactly like a subschema that doesn't apply. As a result, type constraints inside `oneOf` branches are not enforced for whichever branch does not match. The Model Context Protocol (MCP) 2026-07-28 schema therefore advises that when a `Tool`'s `inputSchema` uses composition keywords, you declare `properties` at the schema root and keep the branches to presence assertions like `required`:

```json
"inputSchema": {
  "type": "object",
  "properties": {
    "a": { "type": "number" },
    "b": { "type": "number" }
  },
  "oneOf": [{ "required": ["a"] }, { "required": ["b"] }]
}
```

The types now sit at the root, and the branches only state which argument is present.